**Q: I assumed Claude's spreadsheet feature just produces one flat table of values for me to paste somewhere else. Is that all it does?**

No. Claude Sheets, one of the artifact types that Anthropic announced alongside Claude Whiteboards and Claude Data, is collaborative and covers more than a single table. In Claude Sheets, a team and Claude build spreadsheets together. They can collaboratively organize data, create and edit formulas, and work across multiple tabs. Anthropic also says that Claude carries the same context through every step, so an idea can carry over from a whiteboard to a spreadsheet and then to a dashboard without anyone repeating the details.